**`files.store` edits: order of operations on Compose**

`files.store` names the file store of the preview Files API, and each edit to it on a self-hosted Claude Managed Agents Docker Compose stack calls for this sequence:

1. Stop the clients.
2. In a separate terminal, confirm that no session is `running`.
3. Wait 1 minute longer than `CMA_SANDBOX_MAX_IDLE`, or 2 minutes if it isn't set, so idle sandboxes save their memory store files.
4. In the Compose terminal, restart the server and the sandbox service:

```bash
docker compose stop sandbox
docker compose up -d --force-recreate cma-server sandbox
```